Ingrid administers a dozen agents for a furniture retailer and tracks their owners and rollout stages in key-value labels. After a reorganization, one agent needs a new owner, a new team label and its obsolete pilot label removed, while its other labels stay put.

The `metadata` parameter of the beta Update Agent endpoint in Claude Managed Agents on Amazon Bedrock (`POST /anthropic/v1/agents/{agent_id}`) carries changes, key by key. A string value adds the key or replaces its value, and null deletes the key:

```json
{"metadata": {"owner": "ingrid", "team": "returns", "pilot": null}}
```

A request without `metadata` leaves the metadata as it is. The stored metadata holds at most 16 keys, each up to 64 characters, with values up to 512 characters. Ingrid should not set the whole field to null, since that does not clear it.